A data engineer, Mei-Ling, is designing a warehouse table for changes to workspace API spending caps. She has columns for the old and new amounts, but she does not yet know what else to store or which columns may be empty.

Her rows come from `workspace_spend_limit_updated` activities in the feed of Anthropic's Compliance API, `GET /v1/compliance/activities`. Each one records a changed amount on a workspace-level API spend limit. Beyond the amounts (`limit_usd` and `previous_limit_usd`) and `request_source`, the activity can carry five optional fields that are each a string or null: `workspace_id`, `tagged_spend_limit_id`, `limit_action`, `organization_id`, and `organization_uuid`. It can also carry `created_at`, an optional string.

Since all six of these fields are optional, Mei-Ling should let their columns be empty. A required constraint on `workspace_id` or `created_at` would reject any record that arrives without that field.